Your familiar workspaces, API keys, and Claude Console settings will be missing after you subscribe through the AWS Console, and this is expected. They belong to your earlier Anthropic organization, while the sign-up provisioned a different one bound to your AWS account. Having bought Claude Enterprise through AWS Marketplace doesn't change this, as that organization also stays apart. Budget time to recreate access and configuration whenever you adopt Claude Platform on AWS.